**Moving an observatory's analysis scripts to a stronger model**

An astronomy group's scripts call an older Claude model to interpret observation logs. The analysis has grown harder, and the maintainer wants a shortlist of more capable options and a sense of what to verify.

Three models suit the capability-first approach of starting strong and optimizing later: Claude Opus 5.6 (`claude-opus-5-6`), Claude Fable 5.2 (`claude-fable-5-2`) and Claude Mythos 5.2 (`claude-mythos-5-2`). The last is limited to organizations verified through Anthropic's verification programs. On all three, adaptive thinking is always on.

Since the scripts already exist, the maintainer checks the migration guides for the chosen model's breaking changes before moving any code. A second check applies to any organization with a zero data retention (ZDR) arrangement: it should look at the model's data retention requirements before using that model.